One Swift app can have a small feature that must work with no connection and another that has to search the web or execute code on a server. The first suits Apple's quick, private on-device model, which is sized for light tasks. The second suits Claude, as does anything needing more context or frontier reasoning. With Claude for Foundation Models (beta), the session code stays the same, and only the `model:` argument of `LanguageModelSession` differs.

```swift
let session = LanguageModelSession(model: ClaudeLanguageModel(name: .opus5_5, auth: auth))
```